**Do customer connections carry over between OAuth apps?**

*Rebrand coming next quarter. I figured we'd register a fresh app in the Claude Console, retire the current one, and keep billing the same linked customers from the new client ID.*

That plan breaks your existing connections. In Linked billing (beta), where customers pay for Claude usage in your product through their own Claude organization, a customer's connection works only with the app that the customer linked. A newly registered app has its own connections, so the ones made through your current app won't work with it.

Keep Linked billing on one production app for as long as your product offers it. A second registration is fine as a separate app for testing.